One question asked in natural language can return one coherent answer even when the relevant material is spread over several company tools. To produce it, Claude breaks the question down into targeted searches, runs them across every source that has been connected, and synthesizes what comes back. The Claude marketplace listing gives this description of how the Enterprise Search plugin works.